`status: skipped` marks certain rows of the variant manifest built by the design-space-explore skill in Anthropic's Claude for Manufacturing plugin. It applies when the skill's parametric check found that a requested parameter isn't driving the CAD model: the variants that would have varied only that parameter are skipped, and their `status_detail` points back to `requested_not_driving`. The skill keeps skipped distinct from failed. A failure is a model limitation discovered at generation time, while a skip is a configuration that was never viable to attempt.